**Protecting MCP records when nobody signs in**

Without individual accounts, an MCP (Model Context Protocol) server can't check a list of permitted people, so whoever has a record's ID can use it. Protection then comes from the ID itself, which MCP calls a handle. It should expire after a set time, and it should be hard to guess, like `7106843b-7d69-4e36-a6c6-1a29a8ff2e0b`. A Python server gets that kind of value from `uuid.uuid4()`:

```python
import uuid

event_id = str(uuid.uuid4())  # make the handle
```